Three hundred apartment listings were checked for a student-housing site, but no summary came. The Claude Managed Agents (beta) session, which uses dynamic workflows, went idle with `retries_exhausted` (the agent gave up on an error) and did not return to `running` on its own.

The client treats this as a failed agent turn and has two ways forward. It can send a `user.message` to let the agent go on, shown here in the Python SDK:

```python
client.beta.sessions.events.send(
    session.id,
    events=[{"type": "user.message", "content": [{"type": "text", "text": "Please continue."}]}],
)
```

Or it can read each workflow run's result from that run's `workflow_run.status_ended` event, switching on `result.type`. A value of `completed` means the workflow finished, which is no sign that the work passed.

Had the session gone `running` again unprompted, the agent would have been taking its turn on a run's ending notice, and waiting for the next idle would have been correct.